The Box connector for Claude supports previewing, revising and saving content. A user can preview content beside the conversation, ask for revisions, and save files directly to Box, whether the files are new or updated. Claude Docs are among the files that can be saved this way. For binary files, uploads and downloads require an administrator to enable the relevant Box MCP Server tools.